Appliance manuals are the core of a repair shop's help bot, and the developer tries uploading them as stored files so requests can refer to them. Every such request to the bot's Claude Sonnet 5.5 deployment in Microsoft Foundry returns `400 Bad Request`.

The cause is the hosting option. The deployment was created with **Default settings**, which selects Hosted on Azure for models offering both options. The Files API, code execution, Agent Skills, and programmatic tool calling are available only on deployments hosted on Anthropic. Azure-hosted deployments reject them with that error by design.

To fix it, the developer creates a new Claude Sonnet 5.5 deployment through **Custom settings**, picks the **Model version** labeled Hosted on Anthropic, and passes the new deployment name in `model`. Claude Code handles this differently: it detects Azure-hosted deployments and automatically adapts its feature set.